**Which tasks need a trial run before the reply?**

Debugging, analysis and agent tasks share a trait: they take several steps. They suffer when a model has to begin its answer straight away. Claude models, Claude Opus 5.6 among them, build output token by token (each token being a word or a piece of one), so a reply with no preliminary stage has no place to try an idea or spot an error first. The Claude Platform feature that provides this stage, and that benefits such multi-step work most, is thinking.